Twelve of the 60 baseline cases for a parking-garage help bot on Claude came back with a score of zero, and the developer has averaged them in like any other result. A zero has two possible origins, though: the grader judged the answer and rejected it, or the eval harness failed.

The `/claude-api hillclimb` workflow, which tunes an app in rounds against a fixed eval, triages every zero-scoring baseline case, not a sample of them. The developer opens the per-case error field or the errors sidecar, wherever the runner records failures, and labels each zero as a harness error or a grader verdict. Harness-error cases are excluded from the scored denominator before round 1. If 5 of the 12 zeros turn out to be harness errors, the baseline is scored out of 55, and the 7 grader verdicts stay in as real failures.